**A guest in my Zoom App needs more permissions than they have. How do I ask them again?**

Call `zoomSdk.promptAuthorize()`. The in-client OAuth example in the zoom-apps-sdk skill of the partner-built Zoom plugin (in the anthropics/knowledge-work-plugins repository) uses this method for re-authorization. In-client OAuth means that the user approves access in a popup inside Zoom, with no browser redirect. The example intends `promptAuthorize` for guest mode users who need to upgrade their authorization, and its code comment says to use it when a user needs to grant additional permissions:

```javascript
// Use when user needs to grant additional permissions
await zoomSdk.promptAuthorize();
```

The call takes no arguments in the example. That differs from the initial authorization, which calls `zoomSdk.authorize({ codeChallenge, state })`.